A garden-design service lets customers plan a yard with an agent over several sittings. Fearing the conversation would vanish between visits, its developer built a job that copies every exchange into his own database the moment the agent goes quiet.

Claude Managed Agents, in beta on the Claude API and Claude Platform on AWS with the header `managed-agents-2026-04-01`, already holds on to that history. Sessions, the long-running interactions with an agent, are stateful resources, and their transcripts persist until he deletes them. The copy job isn't needed to guard against expiry. When the `session.status_idled` webhook reports that the agent awaits input, he can fetch the session by ID with the Python SDK:

```python
session = client.beta.sessions.retrieve(event.data.id)
```

Here `event` is the verified webhook payload. Removing old transcripts is his job too. Managed Agents is not eligible for zero data retention (ZDR), except for self-hosted Managed Agents under Legacy ZDR.